A provisioning script at a document-translation company tries to create an Enterprise Frontier Safeguards (EFS) workspace through the Claude Platform Admin API, and the request comes back with `baa_confirmation_required`. The developer starts wrapping the call in a retry loop.

The remedy for that response is to switch tools and create the workspace in the Claude Console. On the Workspaces page, she follows **Create workspace** and selects **Enterprise Frontier Safeguards**, the company's bucket for both storage settings, and a customer-managed key if the company uses one.

One other circumstance sends this step to the Console from the start. A company that needs Anthropic to approve a single user profile covering its whole application should create the workspace there, because the Console is able to request that approval. Outside these two cases, the Admin API is a supported route.